Returning from a week of leave, a contracts manager needs to know how many approvers have been written to about a supplier agreement. Nobody on the team remembers exactly.

The commercial-legal plugin in Anthropic's claude-for-legal repository answers this from files. Its stakeholder-summary skill, which condenses a contract review for a business reader, tells Claude to count the escalations actually routed before writing the summary. Claude reads the review folder, or the matter folder, for drafts matching `escalation-*.md`. These are produced by `escalation-flagger`, the skill that routes one finding at a time. The drafts that count are those produced since the review was written, and each draft names one approver.

The number of drafts is the routed count. Claude sets it against the number of approvers the review named, so that anyone left unrouted shows up in the summary's status block.